**Q: I've only used Claude Code for a couple of days. When it pops up a dialog asking for permission, what are the default keys for answering and moving around?**

Press Enter to confirm and Escape to decline. Up and Down move you between the options, and Space toggles a selection.

If you later want to change these, permission and confirmation dialogs use the `Confirmation` context in `~/.claude/keybindings.json`, which you can open with `/keybindings`. The action names are `confirm:yes` for Enter, `confirm:no` for Escape, `confirm:previous` for Up, `confirm:next` for Down, and `confirm:toggle` for Space. A binding block with `"context": "Confirmation"` maps keystrokes to those names, and Claude Code applies your edits without a restart.